**Headers of Get chat messages**

`anthropic-version` and `x-api-key` are the two request headers defined for Get chat messages, the Claude Compliance API endpoint that returns one chat's message history and file metadata. Both take string values. `x-api-key` is marked optional, while `anthropic-version` carries no such marking.

```
GET /v1/compliance/apps/chats/{claude_chat_id}/messages
anthropic-version: <string>
x-api-key: <string>
```